A marked user profile in Enterprise Frontier Safeguards (EFS) belongs to one customer. The platform's eligibility mark covers that customer only, so the profile isn't reused for anyone else. The normal count is a single profile per customer, and a customer who serves Claude to their own customers gets two. A customer's user profile shouldn't change. When a change is needed, it shouldn't happen more than once in any 30-day period.